**Brainlabs' SEO audit skill**

The SEO audit skill is a Claude skill that the media agency Brainlabs built on a context layer drawn from over a decade of agency work and refined across thousands of iterations from its SEO team. According to Anthropic's case study, the agency's audit skills number in the dozens, each with its own context layer. SEO audits used to vary in quality depending on the strategist. Global CEO Dan Gilbert said the skill "captures the full universe of what to look for and what good looks like."